**What happens when the Claude API's automatic breakpoint and my own marker both want the very last block?**

The TTL (cache lifetime) on each decides it. If your explicit `cache_control` marker on the last block has the same TTL as the request's top-level `cache_control` field, automatic caching becomes a no-op. Here both use the 5-minute default, so the top-level field adds nothing:

```json
{
  "cache_control": {"type": "ephemeral"},
  "messages": [{"role": "user", "content": [
    {"type": "text", "text": "<question>", "cache_control": {"type": "ephemeral"}}
  ]}]
}
```

If the two TTLs disagree, the request fails with a 400. Adding `"ttl": "1h"` to only one of the two `cache_control` objects above would trigger that error, while adding it to both returns you to the no-op case.